**What would a Claude Code skill look like that summarizes a pull request from real GitHub data?**

Fetch the data with the GitHub CLI through dynamic context injection, the `` !`<command>` `` syntax that runs shell commands before Claude sees the skill:

```yaml
---
name: pr-summary
description: Summarize changes in a pull request
context: fork
agent: Explore
allowed-tools: Bash(gh *)
---

## Pull request context
- PR diff: !`gh pr diff`
- PR comments: !`gh pr view --comments`
- Changed files: !`gh pr diff --name-only`

## Your task
Summarize this pull request...
```

The three `gh` commands run first, and Claude Code inserts their output into the prompt, so the diff, comments and file list are already present when Claude reads the task. `context: fork` runs the skill in a forked subagent, and `allowed-tools: Bash(gh *)` pre-approves the `gh` commands.